**`url_sources` on the `web_fetch` tool config**

`url_sources` is a read-only attribute of `tools.agent_toolset_20260401.configs.web_fetch` in the `anthropic_beta_bedrock_agent` data source, which the public beta Anthropic Terraform provider uses to retrieve a Managed Agents agent on Amazon Bedrock. It states which sources contribute URLs that the `web_fetch` tool may fetch. Its type is Attributes, and the value is always in the object form. When `url_sources` is not set, it is null, and null allows every source.

```
tools.agent_toolset_20260401.configs.web_fetch.url_sources
```